**Clinical Trial Forecast: search terms for a trial's record**

The Clinical Trial Forecast skill, in Anthropic's anthropics/life-sciences repository, tells Claude what to search for when it has to build a trial's record from web search. The first term is the NCT id, the trial's registry identifier. Once the trial's acronym or title is known, Claude is told to search for that as well. This procedure applies only in a run that has no registry connector and no web fetch but is allowed to use web search.